Anthropic's guide "Building effective AI agents" opens its chapter on common architecture patterns by saying that a successful agent implementation depends on three choices: the models, the technologies and the architectural approach. Its example contrasts two systems. A customer support agent that handles routine queries needs a fundamentally different design from a multi-domain research system that analyzes complex datasets. Teams that understand the patterns, the guide says, can match technical complexity to business requirements and avoid over-engineering, which raises costs without delivering proportional value.